Whether the reference implementation is finished decides between two similar labels on proposals to change the Model Context Protocol (MCP). If a Specification Enhancement Proposal (SEP) has been accepted and that implementation is pending, its status is Accepted. Once the SEP is finalized and the reference implementation is complete, the status that applies is Final. Anyone checking that a SEP has a completed reference implementation behind it should look for Final.